**The 6 GiB default of `server.resources.limits.memory`**

`server.resources.limits.memory` is 6 GiB by default in the server Helm chart of self-hosted Claude Managed Agents. By default, the event read limit, which is the most bytes of one thread's events that the server reads into memory, depends on the container's memory limit. Raising this chart value and applying the change therefore raises the read limit on Kubernetes. If the deployment sets `server.goMemLimit`, raise that value too.